# cURL, the `ant` CLI, or the SDK: who fetches the next page in the Claude Tag API?

Lists in the Claude Tag API, a beta for Claude Enterprise organizations that manage Claude Tag in Slack, behave the same for every client. Results arrive newest first by `created_at`, which is the only order offered. The page size is `limit`: 20 unless you set it, and any value outside 1–100 gets a `400`. Clients differ in who follows the cursor.

| Client | Who requests further pages |
| --- | --- |
| SDK auto-paginating iterator | The SDK |
| `ant` CLI | The CLI |
| `ant` CLI with `--format raw` | You |
| cURL | You |

With the first two, `limit` doesn't cap the total. This Python loop visits all of a workspace's channels, identified by Slack's own workspace ID:

```python
client = anthropic.Anthropic()

channels = client.beta.organization.claude_tag.slack_channels.list(
    slack_workspace_id="T01ABCD2EFG"
)

for channel in channels:
    print(f"{channel.id}: {channel.slack.channel_id}")
```

With the last two, take `next_page` from the JSON response and send it, exactly as received, as `page` on the following request. Continue until you see `"next_page": null`. Never parse, edit, or build a cursor yourself. Leave the remaining query parameters alone between requests; switching `include_inherited`, the choice between stored and inherited values, returns `400`.

One request skips paging altogether. When the channel list request also includes `slack_channel_id`, which in a query parameter is Slack's own channel ID, it looks up that one channel. It disregards the cursor and any valid limit, and no cursor comes back in the response.